**Two Claude citations from the same text file: one ends at character 20 and the next starts at character 20. Do they overlap by a character?**

They don't, because end indices in Claude API citations are exclusive. Take the plain text document "The grass is green. The sky is blue." A `char_location` citation with `start_char_index` 0 and `end_char_index` 20 stops just before position 20, which is where the second citation (20 to 36) begins. The ranges touch without sharing anything.

```python
text = "The grass is green. The sky is blue."
text[0:20]   # "The grass is green. "
text[20:36]  # "The sky is blue."
```

PDF citations end the same way. A `page_location` citation of page 5 alone has `start_page_number` 5 and `end_page_number` 6.